**User, project, local: what's the difference when installing a Claude Code plugin?**

Those are the three install scopes, and they decide who gets the plugin enabled and where:

* **User scope**: enabled for you in every project on this computer.
* **Project scope**: enabled for everyone who works in the repository, through the committed `.claude/settings.json`. Each collaborator still installs the plugin on their own machine.
* **Local scope**: enabled for you, in this repository only.

So a plugin you want everywhere you work on one computer fits user scope, one the whole team should use in a repository fits project scope, and one you alone want in a single repository fits local scope.